**Q: We run a gateway that receives MCP webhooks and relays them to our agent client. Which of the non-event messages do we pass along?**

Two of the three. The MCP Events extension (SEP-3415, 2026-10-05) defines control envelopes, webhook bodies with a top-level `type` field. Your endpoint MUST forward `gap` envelopes (events were skipped) and `terminated` envelopes (the subscription ended) to the consuming client, using the same channel that it uses to forward events.

A `verification` envelope stays at the gateway. It is the server's challenge to confirm that the endpoint wants deliveries, and the endpoint answers it directly in the HTTP response by echoing the `challenge` value in a `2xx` body. The client does not need a relayed copy, because it learns the outcome from the result of its `events/subscribe` call.